**I turned off the account block, but one person still sees "This account is not approved by your enterprise admin" in Claude Desktop. Why?**

That message means a blocked account is signed in on the device. In that state, the device doesn't get changes to the **Block other accounts after a member signs in** switch or the **Allowed organizations** list from the Enterprise Admin Console.

Ask the person to log out and sign in to your organization so that the device can get the change. If they have no account in your organization, remove the block on the device itself: after signing out, they quit Claude Desktop and delete `saved-org-lock.json` from the application data directory. Should a user sign in to your organization there while the switch is on, the block comes back.